Waiting for the decision is the right move in one case: your company has applied, and the application's page offers no **Finish setup** to click through to the terms. If no application exists yet, submit one. If the portal can't be opened, or these cases don't explain the missing access, turn to support or the Anthropic account team. For organizations on Claude Models on Google Cloud (Anthropic managed), the Verification Portal's card for the beta Enterprise Frontier Safeguards separates the situations: **View** once applied, **Apply** when an application is still needed.